**Troubleshooting: the Claude Approvals check depends on Code Review or a classifier**

Claude Approvals sometimes needs an answer from Code Review, which posts findings on a pull request, or from a classifier such as `repo/change_risk`. The check's title, shown beside its name in GitHub's list of checks, tells you which case you have.

*Symptom: the title is **Waiting for Code Review**, **Waiting for repo/change_risk**, or **Waiting for classifiers**.*
The answer is still pending. Wait for the result.

*Symptom: the title is **A classifier had no result** or **A classifier has not run**.*
Rerun the Claude Approvals check. The same fix applies when a name replaces "A classifier", as in **repo/change_risk has not run**.

*Symptom: the title is **Held by Code Review's findings**.*
Fix the findings that Code Review posted on the pull request and push. There is a second route for people named in the policy's `findings` list: they can resolve the findings' threads. Resolving threads may not release the check, and if it is still held afterward, push a fix.

*Symptom: you pushed a fix and the check is still held.*
A failed Code Review from an earlier commit can keep holding the check after the fix lands. See whether a new review has started. If none has, post a new comment on the pull request with only this text:

```
@claude review
```

The comment must be new and must contain nothing else. Posting this command takes write access to the repository.